**How is Claude supposed to tell whether a connected Dropbox or Drive belongs to my business in the Small Business plugin?**

The first tenant-scope rule in Anthropic's Small Business plugin sets a check that comes before the first read. A document store, meaning Google Drive, M365, Notion or Dropbox, is an input for the owner's own files only, and Claude is told to confirm ownership in one of two ways. Either the connected account's email domain or display name matches the `## Business context` block, which holds the business name and website domain, or the owner has named the folder or file in the current session. When neither holds, Claude is told to ask the owner before reading anything.